"Ship Your First Managed Agent" is a workshop sample kept in the `ship-your-first-managed-agent/` directory of anthropics/cwc-workshops, Anthropic's GitHub repository of materials from the Code with Claude workshops that Anthropic runs. Its README marks it as a workshop sample that is not maintained and does not accept contributions, and the repository as a whole carries the same notice. The sample teaches how to build an agent team on Claude Managed Agents.